A Python service that turns meeting transcripts into action items calls `client.messages.parse()` and occasionally crashes with `pydantic.ValidationError`. Nothing in the exception says why Claude stopped.

One possible cause is `schema_enforcement_failed`, the stop reason that models later than Claude 5.5 can return when structured outputs, Claude API replies constrained to a JSON schema, don't match. If the JSON is cut short at that stop, `client.messages.parse()` raises `pydantic.ValidationError` in the Python SDK and `AnthropicError` in the TypeScript SDK. A stream helper given an output format raises it too. The stop reason goes unnamed in the error.

Two fixes are available. The service can catch the exception, or it can switch to `client.messages.create()`, inspect `stop_reason` and parse only at `end_turn`. The second route lets the logs record which stop reason occurred.